When Claude works through a task in Claude Desktop on 3P with no approval prompts for connectors, file edits, shell commands, or web pages, and with no safety classifier checking its actions, the task is running in bypass permissions mode, which the app labels **Skip all approvals**. An administrator decides whether users get this mode, and it needs Claude Desktop 20.3155.0 or later. Before allowing it, the administrator should weigh the warning that comes with it: organization data can be put at risk.